Dividing a character count by an average gives only an approximation of a text's length in tokens, the smallest units that Claude processes. The ratio of characters to tokens shifts with the Claude model and with the language the text is written in. When a precise number is required, choose the model you plan to use and run token counting with that model.